On Friday evening, Gustavo exited Claude Code in the middle of a code review that three helpers were sharing. On Monday he resumed the session, and the coordinating session could not reach the helper that had been reading the authentication code.

He has met a current limitation of agent teams, the experimental Claude Code feature enabled by `CLAUDE_CODE_EXPERIMENTAL_AGENT_TEAMS=1`. A team has one lead session and several teammates, each an independent Claude Code instance. His ran in in-process mode, the default, where teammates appear in the agent panel below the prompt input. Exiting and resuming leaves in-process teammates stopped.

When the lead can't reach a teammate after a resume, the fix is to tell the lead to spawn a new one. Gustavo writes:

```text
The authentication reviewer is no longer running. Spawn a new teammate to continue that review.
```